**We'd rather our agent's tools execute in our own environment than on Anthropic's side. Was that ever offered for Claude Managed Agents, and did AWS customers get it too?**

Yes to both, on different dates. The feature is called self-hosted sandboxes. It became available for Claude Managed Agents on May 19, 2026, as an alternative to running tool execution in Anthropic's infrastructure.

Claude Platform on AWS, which offers the Claude API through AWS billing and IAM authentication, received self-hosted sandboxes ten days later, on May 29, 2026. That AWS release also brought new IAM actions and a managed policy named `AnthropicSelfHostedEnvironmentAccess`.